**I run Claude Code's self-hosted runner. Did the November 2026 update move my clones? One repo got cloned again into a different folder.**

No existing clone was moved. Claude Code 2.1.329 (November 19, 2026) made two changes to the self-hosted runner's clone folders.

First, when a second host name has a repository with the same owner/name, that clone goes under `_repos/clones/<host>/` in the base folder.

Second, repositories with unusual characters in their address path clone anew in a new folder, which may explain what you saw. The old clone stays put, but rules and volumes that name the old folder stop applying. Check any such rules and volumes against the new folder.